The `/webhook` handler in the queued version of the Zoom plugin's Recording Download Pipeline listens for Zoom's `recording.completed` event. It pulls `uuid`, `recording_files` and `topic` out of `payload.object`, adds one job per recording file to `recordingQueue` (a Bull queue), and then responds with HTTP 200.

```javascript
app.post('/webhook', async (req, res) => {
  if (req.body.event === 'recording.completed') {
    const { uuid, recording_files, topic } = req.body.payload.object;

    for (const file of recording_files) {
      await recordingQueue.add(
        { file, meetingUuid: uuid, topic },
        { attempts: 3, backoff: { type: 'exponential', delay: 5000 }}
      );
    }
  }
  res.status(200).send();
});
```